Each quarter, a compliance officer at a bank exports records by hand and reads through them. She hears that Anthropic has released an interface for Claude Platform audit logs and wonders what problem it was built to solve.

Anthropic gave its reason when it announced the Claude Platform Compliance API on March 30, 2026. Organizations in regulated industries, such as financial services, healthcare and legal, need detailed records of "who accessed what, when, and what changed." Without programmatic access to that data, Anthropic says, compliance teams have to rely on manual exports and periodic reviews, and those methods don't scale.

The Compliance API answers this with an activity feed, a log of security-relevant events that admins fetch by program. Her bank would start by asking its Anthropic account team to enable it.